**Gateway failover on model-not-found responses**

A model-not-found response started to advance the gateway's failover chain with the Claude Code release of July 1, 2026, version 2.1.198. That release also widened the set of upstream providers the gateway supported by one. The provider added was Claude Platform on AWS, which goes by the identifier anthropicAws.